The Taktile connector for Claude works with Taktile's Case Management through tools that carry the `case_management__` prefix. Its Claude marketplace listing includes these:

```
case_management__create_case
case_management__get_case
case_management__add_case_comment
case_management__complete_case_task
case_management__create_queue
case_management__create_template
case_management__create_template_version
```

Going by their names, four act on cases and their comments or tasks, one creates a queue, and two create templates and template versions.